**Eval-Driven Agent Development**

"Eval-Driven Agent Development" is a Code with Claude workshop in `eval-driven-agent-development/` of Anthropic's GitHub repository `anthropics/cwc-workshops`. It iterates a Managed Agent that generates PPTX slide files through six variants: naive, visual, typography, palette, density and QA-loop. Each variant is scored against a 10-task suite by a two-layer grader, which combines programmatic `.pptx` XML metrics with LLM-as-judge (a language model acting as grader) on the rendered slides. As a result, every prompt change is measured.